**How long Managed Agents transcripts are kept**

Session transcripts in Claude Managed Agents stay in place until you delete them, since a session is a stateful resource. In data-handling terms, Managed Agents is not eligible for zero data retention (ZDR). Memory stores in self-hosted sandboxes, which are in beta, share that status. The only case carved out from the ineligibility is self-hosted Managed Agents under Legacy ZDR.